**Link text shows, click does nothing**

*My terminal handles OSC 8 hyperlinks. In the Claude Code status line the link text is visible but dead. Can I force it on?*

Yes. When link text appears but isn't clickable, Claude Code may not have detected hyperlink support in your terminal. The `FORCE_HYPERLINK` environment variable overrides that detection, and it must be set before Claude Code launches:

```bash
FORCE_HYPERLINK=1 claude
```

In PowerShell, set the variable in the current session first and then start Claude Code:

```powershell
$env:FORCE_HYPERLINK = "1"; claude
```

The override concerns detection only. The terminal still needs OSC 8 support (Terminal.app has no clickable links), and SSH or tmux may strip the sequences depending on configuration.